Riders message a tram network's lost property bot, which searches items through an MCP server, a remote service offering tools. The Go developer wants a log line for every remote call and every failure, but so far he prints only the final answer.

With the MCP connector (beta) on the Claude API, that activity appears as blocks in `response.Content` from `client.Beta.Messages.New`. The Go SDK exposes them through a type switch on `block.AsAny()`.

```go
for _, block := range response.Content {
    switch b := block.AsAny().(type) {
    case anthropic.BetaMCPToolUseBlock:
        fmt.Println("call:", b.ServerName, b.Name, b.Input)
    case anthropic.BetaMCPToolResultBlock:
        fmt.Println("result:", b.IsError, b.JSON.Content.Raw())
    }
}
```

An `anthropic.BetaMCPToolUseBlock` records a call: the server, the tool and the input. An `anthropic.BetaMCPToolResultBlock` records the outcome, with `IsError` flagging a failure and `b.JSON.Content.Raw()` giving the raw content.